`anthropic-version` and `anthropic-beta` are the two optional headers of Get Agent (Amazon Bedrock), the beta Claude API endpoint that retrieves a Managed Agents agent with `GET /anthropic/v1/agents/{agent_id}`. The `anthropic-version` header is a string. The `anthropic-beta` header is an array of `AnthropicBeta` values. Anthropic's example curl request sets both of them:

```bash
-H 'anthropic-version: 2026-10-21' \
-H 'anthropic-beta: managed-agents-2026-04-01'
```